Marek, who looks after a university lab's analysis code, wants to know that his nightly automated review works before he leaves it unattended. He plans to test it under his own login and then put the job in another account's crontab.

Testing first is right, but switching accounts is not. With the Claude Cookbook's `scheduled_review.py` (Claude Agent SDK for Python), one manual run from the service directory comes before scheduling:

```bash
cd /srv/reviewer && . ./reviewer.env && .venv/bin/python scheduled_review.py /path/to/your/repo
```

This run is cold, meaning a full review with no earlier session to continue. It prints `REVIEW-RUN-COMPLETE: cold` and creates the two things that scheduled runs resume from: the `.last_review_session` file and the session transcript.

Because the transcript lives under the home directory of the user who ran the command, the cron entry must belong to that same user. Marek should pick the account first and use it for both steps.